**Tight budget here. What does it cost to figure out why a Claude API integration is slow?**

Possibly nothing. You have three sources of evidence, and two of them are unbilled. Go through them cheapest first:

1. The application's own timing logs: per-call timestamps and `usage` objects, rolled up per task. No charge.
2. The code that builds requests and runs the agent loop. Also no charge, and it is the only place to find structural facts that logs don't record.
3. A timed baseline run of the current setup. This one makes real API calls and is billed.

Since only the third step spends money, estimate its cost and get approval from whoever owns the budget before starting it.